A clean, minimal and uniform look is the goal of several layout rules for a comps spreadsheet, the workbook that compares a company with its peers. Borders are left off, every column gets an even width, data rows keep a consistent height of typically 20-25pt, and each metric is centered in its cell. Figures carry thousands separators and a suitable number of decimals. These rules appear in the formatting checklist of Anthropic's comps-analysis skill in the financial-services repository, which is optional and adaptable to user preferences.